Omitting a key and sending it with the value `null` are separate requests, and Go code using the Anthropic SDK for the Claude API needs a helper for the second. For an optional primitive of type `param.Opt[T]`, assign `param.Null[T]()`. For a field holding a struct of type `T`, assign `param.NullStruct[T]()`. To verify that a field was marked this way, pass it to `param.IsNull`.

```go
p.Name = param.Null[string]()
param.IsNull(p.Name) // true

p.Point = param.NullStruct[Point]()
param.IsNull(p.Point) // true
```